**Which hosts to open before a Claude Desktop rollout**

There is no single firewall allowlist for every Claude Desktop deployment that uses an organization's own inference provider, because the required hosts follow from the settings chosen. An administrator preparing an MDM rollout should open the perimeter firewall first, for two groups of hosts: those on the app's exported allowlist, and those that the list can omit but that enabled features rely on. The exported list comes from the in-app configuration window, in the section named **Egress**.